**`aws bedrock list-inference-profiles`**

The AWS CLI command `aws bedrock list-inference-profiles` prints the inference profile IDs that you can call on Amazon Bedrock from one region. An inference profile ID is the value you pass to call a Claude model on the `bedrock-runtime` endpoint: a prefix, a period, and the base model ID, as in `global.anthropic.claude-opus-5-6` for Claude Opus 5.6. The `--region` flag selects the region to check, so replace `us-west-2` with your own.

```bash
aws bedrock list-inference-profiles --region us-west-2
```